**HTTP 410 while paging through the legacy cost report**

An HTTP 410 partway through a multi-page read of Claude Enterprise cost data means the cursor expired after a data refresh, and the fix is to begin again at the first page. The cursor in question is `next_page`, returned by the Claude API's `GET /v1/organizations/analytics/cost_report` (Get Cost Over Time). A client sends it as `page`, leaving the rest of the query unchanged, whenever a response shows `"has_more": true`. This legacy endpoint requires an API key with the `read:analytics` scope, and `GET /v1/organizations/analytics/cost` is recommended in its place for new integrations.